# A conversation about confirmation prompts in a Claude API agent

Two developers are reviewing an office assistant agent built on the Claude API. So far its only tool is bash, through which Claude issues shell commands.

**Noor:** We want users to approve risky actions. Won't Claude pause by itself at the points our policy requires?

**Idris:** Claude doesn't know our approval policy, and it doesn't know our security boundary or our interface either. It emits tool calls. Our harness, the code that receives those calls, is what handles them, so the gate belongs there.

**Noor:** Which actions get a gate? Confirming every one would be tiresome.

**Idris:** Ask whether the action can be undone. Deleting data, sending a message and calling an external API are hard to reverse, so those are the ones to put behind user confirmation. They are natural candidates for tools of their own.

**Noor:** The assistant sends mail through bash today. Can't the harness catch that?

**Idris:** What reaches the harness is something like `bash -c "curl -X POST ..."`, and a command string of that kind is hard to gate. Give Claude a `send_email` tool and the check is easy: when that tool is called, ask the user before running it.

**Noor:** Was starting with bash a mistake, then?

**Idris:** No, that is the recommended order. Bash comes first because it covers the most ground. An action moves to a dedicated tool when the harness needs to gate it, render it, audit it or parallelize it, and sending mail has now reached that point.